The claude-for-msft-365-install plugin, in the GitHub repository anthropics/financial-services, is admin tooling for configuring the Claude Office add-in. Its guidance says that several add-in manifest configurations require an Entra (Azure AD) app registration in the customer's own tenant instead of Anthropic's default multi-tenant app. There are two possible reasons. Either the token's `aud` (audience) claim must match a resource that the customer controls, or the customer's tenant is in a sovereign cloud where Anthropic's app does not exist.